**Testing several things at once in an approval rule**

To make a Claude Approvals rule depend on more than one test, put all the tests in a single double-quoted string, link them with uppercase `AND` or `OR`, and add parentheses wherever both words appear. Each test begins with the name of a fact about the pull request or repository, such as `pr/files_changed`, or of a classifier, such as `repo/change_risk`, followed by one of `=`, `!=`, `<`, `<=`, `>`, `>=`. This string is called a condition, and its only other forms are plain `true` and `false`.

```yaml
if: "claude/code_review = pass AND (pr/files_changed <= 50 OR repo/change_risk <= medium)"
```